Greg administers internal tooling at a logistics firm. A vendor's Model Context Protocol (MCP) server is about to start advertising a logo and a documentation link, and several teams still use an older client that shows text labels only. He is considering holding the update until every client is replaced.

He need not wait on that account. In MCP proposal SEP-973 (created 2025-07-15, status Final), both new fields are optional:

```typescript
icons?: Icon[];
websiteUrl?: string;
```

Because of that, existing implementations remain fully compatible, and clients that ignore the fields fall back to existing behavior. The older client keeps showing its text labels, while a client that supports rendering icons can display the logo. Servers that never add the fields stay compatible too. For protocol changes made after the proposal was finalized, Greg consults the current MCP specification and its changelog.